**Q: What if an MCP webhook hits my gateway before the subscribe response does?**

Signature checks aren't the obstacle. Under SEP-3415, the MCP Events Extension (created 2026-10-05, Final), the client supplies the secret, so the receiver can verify even the first delivery.

Routing can lag, though. If a delivery names a subscription `id` that your gateway hasn't been told to route, it SHOULD return a retryable status, `503` or `425 Too Early`, and the server's backoff redelivers it. Deduplication on `webhook-id` and cursor replay make this safe. The advice covers events and the `gap` and `terminated` control envelopes.

A `verification` envelope is the exception. On a first subscribe it always arrives before the receiver has been given the `id`, and the endpoint answers it by echoing its `challenge` in a `2xx` body.